A sanity check in a credit union's metrics pipeline asserts that the weekly active users per product sum to the overall count, and it has started failing. The Claude Enterprise organization recently rolled out Chat and Cowork unified, which brings Cowork's features into claude.ai chat.

The assertion is wrong. In the Claude Enterprise Analytics API, some activity from these users, such as voice mode, can still be reported under chat or Cowork. A user's activity can also split between products on the day they start using the feature or the day it is turned off for them, and how it splits is not guaranteed. One person can therefore appear in both the chat or Cowork counts and the unified counts. Weekly and monthly windows can count them in both even when the two kinds of activity fall on different days. The pipeline should drop the check and use the overall active user count for headcount.